The Deploy (CD) stage at Anthropic relies on a staging environment for external penetration testing of major launches and for periodic DAST (dynamic application security testing) scans, which catch logic bugs that static scans have missed or can't see. As of Deputy CISO Jason Clinton's July 21, 2026 article, Anthropic was implementing continuous AI-powered DAST scans there. These look for system-level vulnerabilities where the assumptions between two or more services are incorrect. Clinton's enduring principle for the stage is "Dynamic testing should match deployment cadence."